**`attested_internal` in `meeting_assistant_started`**

`attested_internal` is a boolean on the `meeting_assistant_started` activity in the Claude API's compliance feed (`GET /v1/compliance/activities`), logged when the Claude Meetings assistant is started. It says whether the member's app stated that everyone in the meeting belongs to the organization. The app makes that statement when the member confirmed it or when the app checked the invitation. The field is always false for starts whose `start_path` is `scheduled` (joined from the calendar) and for starts the app sent by itself.